A readable label such as "Code review session" can be attached to a run of a Claude Managed Agents agent under the `managed-agents-2026-04-01` beta. The agent has its own `name`, set on `POST /v1/agents`, while the label for the session is sent in the body of `POST /v1/sessions`. Leaving the label out is fine, as in a creation request that sets a spend `budget` and no label. The field for it is `title`:

```json
"title": "Code review session"
```